**Q: The little toolbar that hovered over my selected element in Claude Design has vanished. Where did it go, and can I use it from the keyboard?**

Check whether the properties panel is open. The toolbar floats over a selection only while that panel is closed, and Cmd+\ (Ctrl+\ on Windows) opens or closes the panel.

With something selected and the panel closed, press F6 until you reach the toolbar. Its controls respond to the arrow keys, which move from one to the next, and you can also get to each control with Tab. Home goes to the first control and End to the last. Escape sends you back to the canvas without dropping your selection.